**`configs` entries: three outcomes when a toolset is sent**

`configs` (C#, Go: `Configs`) is a toolset's list of per-tool entries. What you send for the toolset decides each entry's permission policy in Claude Managed Agents on Amazon Bedrock (beta):

| What you send | Result |
| --- | --- |
| An entry with no policy | It is saved with the toolset's policy from that request. |
| An entry that you read and send back | It keeps its policy, even if the toolset's changes. |
| Nothing for that entry | It is dropped, and its tool follows the toolset's settings, including whether it's enabled. |